# Post-incident review: the replacement key that saw only one organization

**Summary.** A weekly reporting job for our Claude Enterprise parent organization was moved to a new Enterprise Admin API key, the credential programs use to manage and report on an organization. The new key covered one organization. The old key had covered all of them.

**What happened.** The old key came from claude.ai and worked across every organization under the parent. Existing keys of that sort, whether from claude.ai or the Claude Console, retain their cross-organization access, so the job had kept working. The engineer made the replacement on the API settings page in claude.ai and assumed it would have the same reach. A key created in claude.ai is for your own organization only.

**What limited the damage.** The old key had not been deleted. The replacement order is to create the new key alongside the old one, switch the program, check its calls, and delete the old key last. The check exposed the gap, and the job went back to the old key.

**Correct path.** A key that spans all organizations under a parent is created on the API keys page of admin.claude.com (https://admin.claude.com/api-keys), under **Identity and access**. Two conditions apply: the parent organization is enrolled in Centralized Management, and it includes a Claude Enterprise organization. A parent that doesn't meet them needs a separate key in each organization.

**Actions.**

1. Confirm the parent's Centralized Management enrollment.
2. Create the key on admin.claude.com. Compliance API scopes need a parent organization owner; a key with group scopes only can be made by a parent organization owner or admin.
3. Switch the job, check its calls for every organization, then delete the old key.